**Is the `anthropic-version` header mandatory on the per-user token report, and what value goes in it?**

It's optional. On the legacy Get Per-User Token Usage endpoint (`GET /v1/organizations/analytics/user_usage_report`), `anthropic-version` is an optional string header. Anthropic's example request includes it with the value `2026-10-21`:

```bash
curl -G https://api.anthropic.com/v1/organizations/analytics/user_usage_report \
    -H 'anthropic-version: 2026-10-21' \
    -H "Authorization: Bearer $ANTHROPIC_API_KEY" \
    -d 'starting_at=2026-09-01T00:00:00Z'
```

What you can't skip is access: the endpoint is for organizations on a Claude Enterprise plan, and the API key needs the `read:analytics` scope. New integrations belong on `GET /v1/organizations/analytics/usage` instead.